**Q: I set `isLocalDevMcpEnabled` to `false`, yet a plugin's local MCP server still starts in Code sessions. Isn't `false` supposed to stop that?**

Not for every plugin. Claude Desktop v20.24353.0 (2027-01-05) changed this managed setting. From that release, with the value `false`, the local Model Context Protocol (MCP) servers of plugins that an administrator requires or installs for all users started in Code sessions. The exception is when `allowedPluginMcpServers` is set. If your plugin is required or installed for everyone and that key isn't set, what you see is expected.

The release made a second change to the key: in organizations with the Enterprise Admin Console, `false` no longer stopped Claude in Chrome.